While improving a Claude-powered flashcard generator, a developer fixes a bug in his grading script. He then opens the loop's state file, sees a hash next to the list of eval scripts, and considers pasting in a new value himself.

That edit is off limits. In the `/claude-api hillclimb` workflow, which iterates on an app against a fixed eval, `_state.json` has two keys describing the eval harness. `harness_paths` lists the harness files, here the script that runs the eval and the script that grades it:

```json
{ "harness_paths": ["eval/run-eval.mjs", "eval/grade.mjs"] }
```

Its neighbor, `harness_sha`, belongs to the eval runner. The runner writes the value when it is invoked with `--approve-harness`, and the field must never be edited by hand. The flashcard developer therefore leaves the hash alone in his editor and lets the runner write it through `--approve-harness`.